`devexpress-winforms-layout` is a skill in DevExpress's Dx Winforms plugin in the Claude marketplace, and its subject is DevExpress WinForms Layout Management: the controls for form layout and docking. One control it covers is `LayoutControl`, including its free, flow and table layout modes. Groups, tabbed groups, size constraints and runtime customization of `LayoutControl` are covered as well.